Rosa automates environment setup for a small platform team. Most add-ons install unattended from her script, but one of them displays a command and asks for approval, and nobody is sitting there to give it.

That plugin uses what Claude Code calls a `command` source: it installs by running a command that its marketplace names. For such plugins, `claude plugin install` shows you the command and asks you to accept it before it runs. A script has no one to answer that prompt, so Rosa passes `--yes`, which accepts it:

```bash
claude plugin install deploy-helper@your-org --yes
```

In this example `deploy-helper` is the plugin and `your-org` is the marketplace. When she runs the install by hand without `--yes`, she sees the marketplace's command and decides at the prompt whether it runs.